# Getting a fresh Claude Tag pairing code without reinstalling

Reinstalling the Claude app in Slack is unnecessary when the Claude Tag setup page refuses a pairing code as invalid, expired, or already used. All that's needed is a replacement code, entered on the setup page as soon as Claude posts it, since each one is single-use and lasts 15 minutes. The Slack admin gets that replacement by repeating the command `@Claude connect`.